Users of a screenwriting assistant chat with Claude over long sessions. The developer wrote a routine that pastes the history into a "please summarize" prompt whenever a session needs condensing, and would prefer a built-in mechanism. The app is in Python and reaches Claude through Amazon Bedrock.

Compaction on demand is the matching feature: it summarizes a conversation. It is a beta, named `compact-2026-09-04`. On the `bedrock-runtime` endpoint, the request goes through `client.beta.messages.create` with the beta name in `betas` and `compaction={"type": "summarize"}` beside the messages.

```python
from anthropic import AnthropicBedrock

client = AnthropicBedrock(aws_region="us-west-2")

response = client.beta.messages.create(
    model="global.anthropic.claude-opus-4-6-v1",
    max_tokens=16000,
    betas=["compact-2026-09-04"],
    messages=[
        {"role": "user", "content": "Name the leads of my heist film."},
        {"role": "assistant", "content": "Mara, Teo, and Ines."},
        {"role": "user", "content": "Now outline act one."},
    ],
    compaction={"type": "summarize"},
)
print(f"Stop reason: {response.stop_reason}")
```

This example calls Claude Opus 4.6, for which the SDK is installed with `pip install -U "anthropic[bedrock]<2"`.